**Q: I'm new to public sector security and came across an Anthropic webinar called "Best Practices for Government: Cyber Defense and Incident Response with Claude." What problem does Anthropic say it's responding to?**

A: Anthropic's description of the webinar sets two pressures against each other. On one side, it says that cyber incidents are on the rise and that "defenders need to move faster than ever." On the other, it says security teams are already stretched, and that specialist work such as malware analysis takes time they don't always have. That mismatch between the need for speed and limited team capacity is Anthropic's stated reason for the session, which was scheduled for January 27, 2027.